Seven resource blocks into a configuration for a real estate listings assistant, a developer has a rhythm and types the eighth by analogy, putting `beta` into the skill's type name. Terraform has trouble with that block only.

The naming in the Anthropic Terraform provider has one exception among these Claude Managed Agents types. Seven of them carry the `beta` prefix:

- `anthropic_beta_agent`
- `anthropic_beta_environment`
- `anthropic_beta_deployment`
- `anthropic_beta_vault`
- `anthropic_beta_vault_credential`
- `anthropic_beta_memory_store`
- `anthropic_beta_memory`

The skill type is plain `anthropic_skill`, so removing `beta_` from the eighth block corrects it. The missing prefix does not change the status of the provider, which as a whole is in beta and can have breaking changes. Remaining types, along with the data sources, are listed on the Terraform Registry under `anthropics/anthropic`.